Linear appears in the Claude Marketplace among the agents and products listings. Its entry is labeled "Product development system" and "Powered by Claude," and it carries the tagline "The product development system for teams and agents." The listing describes Linear as the product development system that engineering, product, and design teams use to plan and build software together.